An escape room design studio wants to tag conversations in which the agent turned something down. A designer rephrased her request at once, work resumed, and the tag never appeared.

On the primary thread of a Claude Managed Agents (beta) session with async tools, only an idle event reports a refusal. While a script works, the thread stays `running`, so nothing reports it yet. A refusal leaves scripts open, and the agent can read your next message before they end. If the agent reads a message first, no event reports the refusal at all, so the studio's tags can miss some.

The scripts feel the effect quietly. After a refusal, their new calls fail with no event until the agent gives a response that isn't a refusal.